Automatic enforcement of brand standards depends on one setup step: the user configures a brand voice and a style guide in local settings. This is how brand standards enforcement is set up in Marketing, the plugin in the Claude plugin marketplace for creating content, planning campaigns and analyzing performance across marketing channels.